**My messages get assembled in several helper functions, so tagging one block for Claude prompt caching is awkward. Can I set it once on the Rust request and verify it?**

Yes to both. The Claude API Rust SDK has a `cache_control` setter on `MessageCreateParams` itself. Called there, it caches up to the last cacheable block, so no helper has to mark anything:

```rust
use anthropic::types::messages::CacheControl;

let params = params.cache_control(CacheControl::ephemeral());
let message = client.messages().create(params).await?;
println!("Cached tokens read: {:?}", message.usage.cache_read_input_tokens);
```

The printed field, `message.usage.cache_read_input_tokens`, is your check: it reports how much of the input was read from the cache. When you do want the breakpoint on one specific block, call the same method on that block param, such as a `TextBlockParam`.